Webhooks that covered a whole organization did not survive the move from the earlier version of Claude Security to the new experience, since they weren't copied. Restoring them in this beta for Enterprise plans is a task for an organization owner. The owner opens the Webhooks page, creates the webhooks again, and chooses the option named "All shared projects."